The developer of a home-renovation estimator kept a note from the previous model: which setting gave good quotes at an acceptable cost. He plans to copy it to Claude Sonnet 5.6. He also wants the model to work harder only at the point in a chat where a homeowner asks for the full cost breakdown.

Copying the note is risky. An effort level, set with `output_config.effort` in the Messages API, might not produce the same amount of thinking on Claude Sonnet 5.6 as on other models. He should run his own sample quotes at several levels and compare quality and cost.

For the breakdown turn, per-message effort fits, because it changes the level mid-conversation. It is in beta and available on supported platforms, so he needs to confirm that his platform is one of them.